The Claude API's beta Add a Telemetry Destination Workspace endpoint, which adds one workspace to a telemetry destination's workspace list, accepts two optional request headers. `anthropic-version` is a string. `anthropic-beta` is an array of AnthropicBeta values. In a curl call to this endpoint, the version header looks like this:

```bash
-H 'anthropic-version: 2026-10-21'
```